**Clearing one channel without disconnecting the workspace**

To wipe what Claude Tag has recorded up to now for just one Slack channel, an Owner works from that channel's page in the admin settings, reached through **Claude's access** and then the **Channels** tab. Claude isn't removed from the channel by this; where Claude Tag is still enabled, it starts fresh when tagged again, under access inherited from the workspace. The command sits in the page's **⋯** menu, though the menu doesn't always list it, and is labeled **Remove this scope**.